A network administrator is puzzled: the agent's traffic to Anthropic is encrypted, yet the sandbox can allow one URL path and refuse another on the same host. He wants to know what sits in the middle and what it can see.

In the NVIDIA OpenShell demo for Claude Managed Agents in anthropics/claude-quickstarts, the policy allows specific method and path pairs on `api.anthropic.com`. To read a method and path, OpenShell decrypts the sandbox's HTTPS requests to that host and re-encrypts them on the way to Anthropic. As a result, OpenShell sees the session token, the per-session credential that the worker in the sandbox uses.

The programs inside accept this arrangement because they trust OpenShell's certificate. For `ant`, `curl`, and `git`, that trust comes through `SSL_CERT_FILE` and equivalents, which OpenShell sets in the sandbox.